**We already built our own orchestration in Claude Code: a folder of subagent prompts, plus a skill that hands work out. Would moving to dynamic workflows mean starting over?**

Starting over isn't necessary. If you have an orchestrator built another way, point Claude at it and ask for a workflow that does the same thing. A folder of subagent prompts and a skill that fans work out are both suitable starting material.

What you get is a dynamic workflow: a JavaScript script, written by Claude, that orchestrates many subagents while a runtime executes it in the background. With subagents or skills, Claude decides what runs next, whereas in a workflow the script holds the plan. When a run does what you wanted, you can save it as a command and rerun it.